# Code review: layered policies in a Claude apps gateway config

This pull request changes the `managed` block of `gateway.yaml` for a Claude apps gateway. It uses `policy_mode: layered`, which applies every policy matching a user and requires Claude Code v2.1.316 or later on every gateway replica.

```yaml
managed:
  policy_mode: layered
  policies:
    - match: { groups: [infra] }
      cli:
        sandbox: { enabled: false }
        disableAllHooks: true
    - match: { groups: [builders] }
      cli:
        permissions: { allow: ["Bash"] }
        availableModels: [best, sonnet]
    - match: {}
      cli:
        sandbox: { enabled: true }
```

**1. The gateway won't start.** In layered mode, `disableAllHooks`, `allowedHttpHookUrls` and `httpHookAllowedEnvVars` are refused in any policy other than `match: {}`, so remove the key from `infra`. A `!` negation in a `Read` or `Edit` rule under `permissions.deny` or `permissions.ask` also blocks startup, and that applies to every policy, the catch-all included. Other settings can be refused too.

**2. Someone in both groups gets `Bash` with no sandbox.** Allow-lists, single values and blocks like `sandbox` are each taken whole from the first-listed matching policy that sets them. The `sandbox` block comes from `infra` and the `Bash` allow comes from `builders`, a looser result than either policy gives alone. Put the policy that allows `Bash` first, and copy the catch-all's entire `sandbox` block into it.

**3. `best` doesn't resolve.** The gateway doesn't match `best` to a model. Write `opus` in its place.

Suggested revision:

```yaml
managed:
  policy_mode: layered
  policies:
    - match: { groups: [builders] }
      cli:
        permissions: { allow: ["Bash"] }
        availableModels: [opus, sonnet]
        sandbox: { enabled: true }
    - match: { groups: [infra] }
      cli:
        sandbox: { enabled: false }
    - match: {}
      cli:
        sandbox: { enabled: true }
```

If `infra` later gets its own `availableModels`, users in both groups will still receive only the `builders` list, since model lists don't add up.